**Q: So the Linked billing code exchange succeeded, I fired off a Claude API request right away to celebrate, and got `user_profile_billing_not_authorized`. Did the link fail?**

It may only be timing. In Linked billing (Claude Platform OAuth, beta), a new connection between the customer's Claude organization and your user profile can need about 10 seconds after the code exchange before it works. When your first customer-billed request is refused with `user_profile_billing_not_authorized` inside that window, wait until the 10 seconds have passed and send it again.

A refusal that continues afterward needs further troubleshooting. On `/v1/messages`, the code is in `error.details.error_code`, so your handler can test for it there.